An admin who removes a gateway from Claude Tag in the console cuts off Claude's use of it immediately, but tokens already issued keep passing verification for up to 10 more minutes, until they expire. Nothing ends them sooner, and a verifier has neither an introspection endpoint to query nor a revocation list to consult. This follows from how the identity token in Federated agent access works: it is not revocable before expiry.